**An outright rejection can be the better failure**

When the Claude API refuses a request field, someone has to fix it. That happened in one measured migration: probes confirmed a field-level rejection on every current Claude model, and comparisons waited until the setting was rewritten. The culprit was a thinking setting in a dated budget-tokens shape. Its period-correct counterpart is accepted everywhere and quietly inflates spending, so a team can go on paying extra with nothing forcing it to notice. Both are kinds of legacy thinking configuration, which is why request parameters get audited before a cost search.